**The authorization code after an `unauthorized_client` refusal**

The authorization code in Claude Platform OAuth linked billing (beta) is what your app exchanges after a customer approves, and it lasts 5 minutes. An `unauthorized_client` refusal doesn't consume it. Fix what is missing from the app's setup in the Claude Console, then exchange the same code again. A saved change can need a few minutes to reach `auth.claude.com`, so a second refusal calls for waiting and retrying. If the code expires before an exchange succeeds, send the customer to approve again.